**I assumed that Zero Data Retention covers a Claude Managed Agents session with an outcome, so the transcript is gone once the run ends. Is that right?**

No. Outcomes in Claude Managed Agents, the beta feature (header `managed-agents-2026-04-01`) where a session iterates toward a defined end result, are not eligible for Zero Data Retention (ZDR). A single exception exists: self-hosted Managed Agents under Legacy ZDR.

Sessions are stateful resources, and a session's transcript persists until you delete it. The agent meeting its outcome doesn't remove that record. If you want the transcript gone, deletion is a step that you take yourself.